**A TypeScript habit that does not transfer to Ruby, PHP or Java**

Developers used to `Anthropic.RateLimitError` in the Anthropic TypeScript SDK may expect Claude API exceptions to sit directly under `Anthropic` in other languages. Three SDKs put them deeper. For a rate-limited request (429), Java code looks in the package `com.anthropic.errors`, PHP code in `Anthropic\Core\Exceptions`, and Ruby code in `Anthropic::Errors`. The bare Ruby spelling `Anthropic::RateLimitError` is a mistake.

```
Ruby:  Anthropic::Errors::RateLimitError
PHP:   Anthropic\Core\Exceptions\RateLimitException
Java:  com.anthropic.errors.RateLimitException
```